**Q: Once my first agent run has started, does launch-your-agent just sit and wait for it to finish?**

It uses the time. While the v0 session (the first run on Claude Managed Agents) is going, Anthropic's launch-your-agent skill for Claude Code has Claude do three things. It edits the spec-sheet page `agent-overview.html` in place, switching the status pill to live, dropping in the IDs as Console links and appending a row to the run log. It drafts NEXT-DIRECTIONS, the plan for later versions such as v1 and v2. And if a memory store was planned during the interview, it seeds that store.